`display_name` was added to RBAC (role-based access control) roles in version 0.132.0 of the Anthropic TypeScript SDK, released on 2026-10-07, and `name` on those roles was deprecated in the same change. Version 0.132.0 also gave list workspaces an `include_default` parameter. A later release, version 1.5.0 on 2026-11-04, added an `ids` filter to list workspaces.